**Available to install** is a plugin availability value that Owners set in the **Organization settings** of a Claude Team or Enterprise organization. It lists the plugin so that members can find it. Each member installs the plugin if they want it, and a member who has installed it can remove it. If the **Default access** menu shows **Available** instead, that label means the same value.